KN035, atezolizumab and durvalumab are known PD-L1 binders that scored near zero in the Binder Gauntlet back-test. On "all three", the mean ipSAE interface confidence from two ESMFold2 configurations and Protenix, the single-domain antibody KN035 scored 0.10. Atezolizumab's variable region (Fv), made single-chain, scored 0.05 in the heavy–linker–light order and 0.07 in the light–linker–heavy order, and durvalumab's Fv scored 0.08 and 0.01 in those same two orders.